Version 2 of the MCP Inspector, the browser-based testing tool that the Python MCP SDK's `mcp dev` command now starts, shows the MCP (Model Context Protocol) server on a card with a switch. Turning that switch on connects the inspector to the server. The switch takes the place of the "Connect" button that developers clicked in version 1.